Metadata and transcripts for cloud sessions arrive separately in the Claude Enterprise Compliance API. A client that has collected session IDs, owners and timestamps has not yet read any prompt or response. Those IDs came from `GET /v1/compliance/apps/sessions/remote`, and each one is then placed in `GET /v1/compliance/apps/sessions/remote/{session_id}/messages` to get its transcript. One Compliance Access Key with `read:compliance_user_data` authorizes both steps. Both also draw down a request budget dedicated to the remote endpoints, on top of the rate limit shared across the Compliance API.